**Rotating a tunnel token when the chart uses Workload Identity Federation**

An ordinary Helm upgrade does not re-run the setup component of Anthropic's MCP tunnel chart, so token rotation has to force it. This applies to Claude Platform MCP tunnels (research preview) installed with programmatic access, where setup signs in through Workload Identity Federation and therefore leaves no API token to revoke. Rotation takes a bump of `tunnel.tokenVersion` in `values.yaml` followed by an upgrade carrying `--set setup.force=true`:

```bash
helm upgrade mcp-tunnel \
  oci://us-docker.pkg.dev/anthropic-public-registry/charts/mcp-tunnel \
  --version 2.1.0 \
  -n mcp-tunnel \
  -f values.yaml \
  --set setup.force=true
```